The plugin-settings skill's hook example, in the plugin-dev toolkit for Claude Code plugins, reads one setting from frontmatter that it has already extracted into the bash variable `FRONTMATTER`. It finds the line starting with `enabled:` using `grep`, strips the key and following spaces using `sed`, and stores the remainder in `ENABLED`. The hook's logic runs only if that value equals `"true"`.

```bash
ENABLED=$(echo "$FRONTMATTER" | grep '^enabled:' | sed 's/enabled: *//')

# Apply settings
if [[ "$ENABLED" == "true" ]]; then
  # Hook is active
  # ...
fi
```